"Setup token" is the certificate option for a Claude Enterprise MCP tunnel that fits when neither "Your own server certificate" nor "Your own CA" does. On a Helm install with this option, the setup component runs first. It stores its certificate authority (CA) and the proxy's server certificate in a Kubernetes Secret named `mcp-tunnel`. The trade-off is that the CA key is in the deployment: anyone who can read the Secrets in that namespace can read the key. The component adds the CA to the tunnel through the tunnel certificate API, which is in beta.